Release notes in the Claude Platform documentation include the system prompt for Claude Fable 5.2 (`claude-fable-5-2`). The published text is the prompt that the model uses on claude.ai and in the Claude apps. It can be read at https://platform.claude.com/docs/en/release-notes/system-prompts/claude-fable-5-2. This is a different reference from the system card, which deals with safety evaluations and deployment decisions.